# How to give `/ship` a branch that it can commit to and push

Claude Code's `/ship` command opens a pull request and then keeps working on it from your session, which is called a watch. It needs a branch that it can commit to and push. When it leaves those steps to you, it says why, and the message can open with `Nothing committed or pushed`, `Nothing pushed`, `I didn't push anything`, `There is no pull request to watch`, or `This branch has no open pull request`. Find your case in these steps.

1. **Leave the default branch.** `/ship` never pushes it. After `you're on the default branch, which /ship never pushes`, move your commits to a new branch from your shell:

   ```bash
   git switch -c <branch>
   ```

2. **Confirm that there is work to propose.** `there is nothing here to open one for` appears when you have no uncommitted changes and the default branch already has every commit on your branch, or merging them would change nothing there. Make a change, or check out the branch that holds your work.

3. **Settle the git state.** In detached HEAD state, check out a branch. In the middle of a rebase, finish it. For `A merge, rebase or similar is unfinished here`, finish or abort the operation. Aborting can discard work.

4. **Check your deny rules.** A deny rule such as `Bash(git push *)` can forbid the commit, the push, or opening the pull request. Take those steps yourself if whoever set the rule agrees. A watch needs `git commit` and `git push` too, so have a rule that forbids either one removed first.

5. **Run `/ship` again** with the same arguments as before.